# Timeline: the first two releases of the Anthropic Terraform provider

The Anthropic Terraform provider, installed from the source address `anthropics/anthropic`, manages an Anthropic organization and its Claude Managed Agents resources as code. This timeline covers its first release and some of the additions in its second.

**2026-12-03, version 0.1.0.** This was the initial public beta release.

**2026-12-15, version 0.2.0.** The additions included the following.

- *New resource types.* `anthropic_beta_external_storage` is a bucket in the user's own cloud account to which Anthropic writes inference data. `anthropic_beta_workspace` uses `inference_data_privacy` to attach that bucket to a workspace. Both types came with a data source for one object and another for a list.
- *Telemetry delivery health.* `anthropic_beta_telemetry_destination` and its two data sources gained a read-only `delivery_health.traces`, which holds `last_error`, `last_error_at` and `last_success_at`. The three attributes with those same names directly under `delivery_health` became deprecated in this version, although they still held their values.
- *Workspace filtering.* The `anthropic_workspaces` data source gained a `user_profile_ids` filter. With it, the data source returns only the workspaces that have one of the listed user profiles attached. The filter accepts at most 10 IDs.
- *Amazon Bedrock.* IAM user and root user caller types were added.
- *Spend limits.* The release added reporting of automatic approvals of spend-limit increases.

The deprecation was followed up a day later. Version 0.3.0 (2026-12-16) removed the deprecated fields from beta telemetry destinations, so the three values are read under `delivery_health.traces`.